**Q: We've used Claude's Microsoft 365 connector since early on. Some write tools show as blocked, and nobody here blocked them. Why, and is it permanent?**

Organizations that used the connector before write tools or the Teams write tools launched have some write tools blocked by default until at least December 9, 2026. Admins can choose a setting for each tool now in Organization settings > Connectors. Setting one to Always allow, which lets Claude use it without asking first, turns it on right away.

On or after December 9, 2026, any such tool that an admin hasn't changed will be set to Always ask, unless the whole connector is set to Blocked. Organizations that have enabled HIPAA aren't part of these changes.